**Worked example: a project whose scope keeps growing**

Dana leads a project at work, and its scope keeps expanding. She wants to do it well, but she can no longer tell which parts deserve attention first. She decides to bring it to Claude, Anthropic's AI assistant, which people chat with and which can act as a collaborator on the things they care about at work or at home. The Claude 101 course on Claude Academy uses this kind of project to illustrate three ways Claude can help.

*Narrowing the scope.* Dana begins by using Claude to pull in data from the tools her team uses. With that data in view, she can see what to prioritize, and she cuts the project down to those priorities.

*Getting unstuck.* One part of the project still isn't clicking for her. She asks Claude to create a visualization of it and uses the result to work through the part she could not follow.

*Returning later.* Dana has to set the project aside for other duties. When she comes back to one piece of it with Claude, she picks up right where she left off. A new idea has occurred to her in the meantime, and she works with Claude to build it into something she is proud to share.

Each step answers a different problem. Team data addresses the question of priorities, a visualization addresses a confusing part, and returning to a piece of the project addresses interrupted work.